**Why a chained Sandbox Runtime proxy may refuse to start**

Exit code 2 at launch is what an operator sees when Anthropic Sandbox Runtime's standalone proxy is told to use an upstream proxy on a Bun older than 1.4.4; when the proxy is a compiled executable, the Bun used for the build is the one that must meet that floor. Start-up also fails if no TLS-termination CA is passed with `--ca-fd`, since running without one would mean refusing every request. Both checks are tied to the `--parent-proxy` option of `srt-proxy`.